**Q: My proposal for a measured Claude API latency search runs to six pages. Too much? What actually needs to be in it?**

Trim it to about a screenful. The plan should say what will run, in what order, how long it will take, what it will cost (given as a range), and what the user will have at the end. It also lists the levers (possible latency changes) that are in, the levers that are out with a reason beside each, the budget for measuring, and the cost limit per task.

One case skips the approval step. A user who has named a budget and said not to wait has already agreed the plan, so you write it at the top of the report and start.